Yusuf wrote a bot that opens a ticket for every plugin his company's zipped collection would drop. Authors complain that some tickets describe nothing they can repair, such as a host that timed out.

His bot reads `plugin_errors` from the report of Validate Plugin Marketplace Archive in the Plugins API; each entry is a plugin that a synchronization into claude.ai would skip. It should look at `error_code` first. For these codes, the right response is to send the same request again later:

- `marketplace_host_rate_limited`
- `marketplace_host_server_error`
- `marketplace_host_timeout`
- `marketplace_host_unreachable`
- `marketplace_repo_access_denied`
- `marketplace_sync_transient_fetch_budget_exhausted`

Any other code usually means something needs fixing, and the entry's `error` text describes it for the ticket. More codes may be added, so the bot must handle unfamiliar values.

The Plugins API serves Claude Enterprise organizations only, excluding Claude Platform (Claude Console) organizations and organizations with HIPAA readiness enabled.